A museum's technician has finished the class that produces slides of a rotating exhibit, yet nothing in his program has told the meeting to begin showing them. He is looking for the call that switches the presentation on.

The Zoom plugin's guide to the Windows Meeting SDK, found at partner-built/zoom-plugin in anthropics/knowledge-work-plugins, starts a virtual share in three steps. The code asks the meeting service for its share controller, an `IMeetingShareController*`, through `GetMeetingShareController()`. It creates the object that implements `IZoomSDKShareSource`, the interface for sending custom screen-share content; the guide names its class `ZoomSDKShareSource`. It then passes that object to `StartShareWithPreviewEnabled`.

```cpp
IMeetingShareController* shareCtrl = meetingService->GetMeetingShareController();
ZoomSDKShareSource* shareSource = new ZoomSDKShareSource();
shareCtrl->StartShareWithPreviewEnabled(shareSource);
```

The SDK then calls the source's callbacks when it is ready to send.